A spreadsheet importer at a language learning app has a single "model" column and a single "tokens" column per row, and it has nowhere to put days when a developer used more than one Claude model in Claude Code. The Claude Code Analytics API, which needs Admin API credentials, returns this detail as a list. The `model_breakdown` array in a record has one entry for each Claude model used:

```json
{
  "model": "claude-opus-5-6",
  "tokens": {
    "input": 100000,
    "output": 35000,
    "cache_read": 10000,
    "cache_creation": 5000
  },
  "estimated_cost": { "currency": "USD", "amount": 113 }
}
```

`model` is the model identifier. `tokens` splits usage into `input`, `output` and the two cache-related counts, `cache_read` and `cache_creation`. `estimated_cost` gives that model's cost estimate in US cents. The importer should write one row per array entry.